**`/plugin` and the VS Code Manage plugins dialog**

The `/plugin` menu in Claude Code was improved in version 2.1.268 (September 10, 2026): installing, enabling or disabling a plugin took effect when the menu was closed, and running `/reload-plugins` afterwards was no longer needed. The Manage plugins dialog in the VS Code extension changed in the same release. It began applying installs, enables, disables and uninstalls to open sessions without a restart.